`/v1/agents`, `/v1/sessions` and `/v1/environments` are the endpoints covered by the data handling status of Claude Managed Agents, a beta feature on the Claude API and Claude Platform on AWS. That status has two parts. For zero data retention (ZDR), the endpoints are not eligible, except for self-hosted Managed Agents under Legacy ZDR. For HIPAA, they are not eligible, and this holds for all Managed Agents sub-features.